**`client.messages.create` from a pod authenticated by WIF (Python SDK)**

`client.messages.create` sends a request to the Claude API. In a Kubernetes pod configured for Workload Identity Federation (WIF), the client behind it is built without arguments, since the Python SDK takes its settings from `ANTHROPIC_IDENTITY_TOKEN_FILE`, `ANTHROPIC_FEDERATION_RULE_ID`, `ANTHROPIC_ORGANIZATION_ID`, `ANTHROPIC_SERVICE_ACCOUNT_ID` and `ANTHROPIC_WORKSPACE_ID`.

```python
import anthropic

client = anthropic.Anthropic()

message = client.messages.create(
    model="claude-opus-5-6",
    max_tokens=1024,
    messages=[{"role": "user", "content": "Hello, Claude"}],
)
print(next(block.text for block in message.content if block.type == "text"))
```

The last line prints the first text block of the reply.